**Advisor: the pairing rule on agent updates**

Advisor is the name Claude Managed Agents (beta) gives to a second model that an agent consults while it works. Not every combination of agent model and advisor model is allowed. The API checks the combination that results from an update: if the two models don't form a valid pair once the change is applied, the request returns a 400 error. Before moving an agent to a new model, check whether its current advisor pairs with that model. If it doesn't, set a different advisor model in that same update request.